**Q: Our Claude API time to first token looks great, but users still wait ages for an answer to appear. I assumed changing the thinking display setting would get the answer started sooner. Won't it?**

No. If the model thinks before answering, the first visible output, meaning the first text or the start of a tool call, arrives only once that thinking is done. This holds whatever the display setting is, so showing or hiding the thinking doesn't let the answer skip ahead of it.

Your metric looks good because time to first token (TTFT) stops at the first token of any kind, and that token can be thinking. Time to first visible output can land many seconds later than TTFT. Log it separately to see the wait your users are describing.